Nothing is written to disk by a chess-commentary service: a Python token provider fetches its JWT-SVID, the short-lived identity token from Idira Secure Workload Access (SWA), for the Claude API's Workload Identity Federation exchange. To see the claims, its developer sets `SPIFFE_ENDPOINT_SOCKET` (`unix:///run/swa-agent/api.sock` on VMs and bare metal, `unix:///tmp/swa-agent/public/api.sock` in Kubernetes) and runs py-spiffe where the workload runs:

```python
import base64, json
from spiffe import JwtSource

with JwtSource() as source:
    svid = source.fetch_svid(audience={"https://api.anthropic.com"})
payload = svid.token.split(".")[1]
claims = json.loads(base64.urlsafe_b64decode(payload + "=" * (-len(payload) % 4)))
print("iss:", claims["iss"])
print("sub:", claims["sub"])
print("aud:", claims["aud"])
print("lifetime (seconds):", claims["exp"] - claims["iat"])
```

The script pads the token's second segment before base64url-decoding it. Location matters: SWA issues no JWT-SVID to a debug container or host shell that the node group's policy doesn't match.